`tool_addition` and `tool_removal` are the content blocks behind mid-conversation tool changes, a beta feature of the Claude Messages API enabled by the header `inline-tools-2026-09-15` or `mid-conversation-tool-changes-2026-07-01`. A `tool_addition` block offers a tool to Claude, and a `tool_removal` block withdraws one. To use them, declare the full tool set in `tools` up front and leave that array unchanged afterward. A removal block looks like this:

```json
{"type": "tool_removal", "tool": {"type": "tool_reference", "name": "get_weather"}}
```